**I'm waiting for a separate side panel display mode in my MCP App, but it never shows up. What value does Claude send for the side panel?**

Claude doesn't report a separate value for the side panel. It reports two display modes for a view, which is one rendered instance of your MCP App's UI:

* `inline` when the view is in the conversation
* `fullscreen` when the view is in the side panel next to the conversation, and also when the view is full screen, filling the chat area

Since the `displayMode` field of the host context is `fullscreen` in both of those places on the web and in Claude Desktop, that value can't tell you which one the view is in. Choose your layout from `hostContext.containerDimensions`, which gives the container's size in pixels.